**Where agent security, tool results and SDK generation fit in MCP's plans**

Someone tracking planned Model Context Protocol (MCP) work on agent credentials, tool calling or SDK tooling will find each topic under its own numbered heading in the roadmap dated 2026-11-16. Security for agents belongs to area 3, Agent Identity and Enterprise-Ready Security. Tool calling and discovery belong to area 4, Improved Primitives. SDKs and quickstarts belong to area 5, Improved SDK Developer Experience. Because the maintainers present this list as their present thinking and promise nothing firm, deliverables can be postponed, reshaped or reprioritized.